**Q: I want my Claude Managed Agents agent to work with Linear and GitHub. I've found `mcp_servers` on the agent, but where does the token go? I expected an auth field right next to the URL.**

There is no auth field there, by design. MCP (Model Context Protocol) servers expose standardized third-party capabilities, for example Asana, GitHub and Linear, and Managed Agents splits their setup into two places.

At agent creation, `mcp_servers` declares which servers to connect to, with only `type`, `name` and `url`. The OAuth credentials go in a vault, the credential store that Anthropic manages on your behalf, and you attach it through `vault_ids` when creating a session. The split keeps secrets out of agent definitions, which are meant to be reused.